**The `revenue` entry type**

`revenue` is the revenue recognition type in the `journal-entry` skill of Anthropic's finance plugin, and it includes deferred revenue adjustments. Claude is instructed to review contracts and performance obligations, calculate the revenue to recognize based on delivery or performance, and adjust deferred revenue balances. The entry debits deferred revenue (or accounts receivable) and credits revenue accounts by stream or category.